A tech lead has hundreds of JavaScript files to convert to TypeScript. Her plan is a spreadsheet that assigns folders to teammates, one pull request at a time, over several sprints.

Claude Code's bundled skill `/batch <instruction>` orchestrates large-scale changes across a codebase in parallel. A bundled skill is a prompt handed to Claude, and this one needs an instruction:

```
/batch migrate src/ from JavaScript to TypeScript
```

The skill researches the codebase, decomposes the work into 5 to 30 independent units, and presents a plan. Once she approves the plan, it spawns one background subagent per unit, each in an isolated worktree. Every subagent implements its unit, runs tests, and opens a PR or reports what happened.

`/batch` requires a git repository or a `WorktreeCreate` hook that creates the worktrees. Outside a git repository it also requires Claude Code v2.1.281 or later.